A maintainer whose project the ecosystem quietly depends on may not match any published applicant category. Anthropic encourages such a person to apply regardless and tell it about the work. The categories this person would be falling outside of are maintainers and library authors, core contributors, active contributors, community builders, and critical infrastructure, the five groups listed for the Claude for Open Source Program and its 6 months of free Claude Max 20x.